**How many deferred tools fit in one request?**

*Is there a cap on catalog size for tool search in the Claude API? We have about 3,000 tools.*

There is, and you are under it. A single request can include at most 10,000 tools with `defer_loading: true`. That flag marks a tool as deferred, meaning the tool search tool loads its definition into Claude's context on demand instead of up front. The limit applies to each request.

At 3,000 tools you can send the whole catalog as deferred definitions in the `tools` array. Leave the search tool itself non-deferred, because the API returns a 400 error if every tool in the request has `defer_loading: true`.